**User interrupts my Python agent with two Claude async tool calls outstanding. One finished a second ago, one's still going. Mark both failed?**

Only the unfinished one. On exit, even after a failure, an async tools loop on the Claude Messages API adds the real result for a call that just finished. A call still running gets `"status": "failed"` with text such as "This tool call was stopped before it finished. Its outcome is unknown." Then stop the work:

```python
stop.set()  # a threading.Event
executor.shutdown(wait=False, cancel_futures=True)
```

Run this in a `finally` block. It sends no request, and the added results matter if you save the conversation and send it again later. Each slow tool also needs its own time limit and must stop when the event is set, child processes included.